Five cache writes and no shared reads is the expected tally when five agents work in parallel on one report, each wrapping it in a slightly different prompt. Their context is the same in substance, yet the rendered bytes differ, so every agent stores an entry that the other four never use. Claude API prompt caching produces this outcome in multi-agent designs because it matches exact prefixes and makes an entry readable only once the response writing it has begun streaming.